# Four Depths of the Zoom Windows Meeting SDK

The singleton-hierarchy guide in the partner-built Zoom plugin, part of Anthropic's knowledge-work-plugins repository, describes the Zoom Windows Meeting SDK as a tree of singletons. A developer reaches a feature by walking down from a root service instead of constructing an object. The guide assigns each depth of the tree its own design purpose.

Level 1 holds the services, whose job is lifecycle management: they are created once and destroyed at cleanup. Level 2 holds the controllers, which group features so that each domain has one controller. Level 3 holds helpers that provide role-based access, with different helpers for a host and an attendee. Level 4 holds batch helpers, a performance optimization that replaces N individual calls with a bulk operation.

The tree goes no deeper than four levels, and two paths reach that depth. Bulk breakout room creation runs `IMeetingService` → `IMeetingBOController` → `IBOCreator` → `IBatchCreateBOHelper`. Bulk contact operations run `IAuthService` → `INotificationServiceHelper` → `IPresenceHelper` → `IBatchRequestContactHelper`.

The breakout path shows how a batch helper is used. An `IBOCreator` hands out the helper through `GetBatchCreateBOHelper()`, and the helper works as a transaction. `CreateBOTransactionBegin()` opens it, `AddNewBoToList()` is called once for each room name, and `CreateBoTransactionCommit()` creates every listed room at once.

Because Level 4 exists specifically for performance, the guide advises batching when possible. It labels a loop that calls `CreateBreakoutRoom()` ten times as slow, and labels the same ten rooms added to one transaction and committed as a single fast batch call.